The default pruning schedule suggested for Claude API computer use screenshots has two numbers: keep the last three screenshots, and prune every 25 turns. Pruning is the removal of older screenshots from the history. Doing it in groups protects prompt caching, since taking out one screenshot every turn invalidates the cache every turn. Pruning is the recommended method for models without preserved thinking; models with preserved thinking should use on-demand compaction (in beta).